**The `ap-accrual` entry type**

`ap-accrual` is the accounts payable accrual type in the `journal-entry` skill of Anthropic's finance plugin. It covers goods or services received but not invoiced by period end. The skill has the amounts calculated from purchase order (PO) receipts, contracts or estimates. The debit goes to expense accounts, or to asset accounts for capitalizable items, and the credit goes to accrued liabilities.